**Q: After the law-student setup interview finishes asking questions, does it save my answers straight away, or is there a check first?**

There is a check first. The cold-start-interview skill, which is the setup interview of the law-student plugin in Anthropic's claude-for-legal repository, tells Claude to re-read every captured answer in order before it writes the plugin config. That pass is meant to catch three things. The first is contradictions between answers. The second is drifted specifics, meaning details like dates or class abbreviations that changed from one part of the interview to another. The third is skipped gaps worth naming, such as a class with no exam format recorded. The config file is written only after this re-read.